**Questions and answers: does the Instrument Data to Allotrope skill fit our lab?**

*What goes in, and what comes out?*
Claude, using the `instrument-data-to-allotrope` skill, takes raw output files from laboratory instruments. CSV, Excel and TXT files are typical inputs. It produces either JSON that follows the standardized Allotrope Simple Model (ASM) or CSVs flattened into two dimensions.

*Which instruments is it meant for?*
Cell counters, plate readers and spectrophotometers are examples of the instruments whose outputs it standardizes. These three are illustrations and not a complete list.

*What would we do with the standardized data?*
The skill targets three uses. Teams can feed the data into downstream analysis, use it in regulatory submissions, or integrate it with enterprise data systems.

*Our company has its own schema. Is the skill still relevant?*
Yes. Allotrope is the standard that the skill converts to, but users can customize the skill to follow their specific data schemas or to write their own file output formats instead.

*Do we have to write a converter ourselves?*
Not from scratch. The skill was built for lab scientists, data managers and informatics teams who face mismatched instrument outputs and need one consistent format without starting the code from nothing.